**I'm new to Lawtern in Claude, and my problem touches several areas of Polish law at once. I honestly don't know where to begin. Is there a skill for that?**

Start with asystent. In the Lawtern plugin for Claude, asystent is the entry point for work with Polish and EU law when a request is general or covers several fields at the same time. It does three things: it identifies what the task is, it establishes which facts are missing, and it leads you to the appropriate Lawtern skill. The other skills in the plugin are more specialized, for example umowy for contracts, spory for disputes and terminy for legal calculations. Lawtern's listing notes that its answers are informational and do not constitute legal advice.